**The shape of the `pluginConfigs` value**

Claude Code's `pluginConfigs` setting is an object whose keys are plugin IDs. Each plugin ID maps to an object with an `options` field, and `options` maps each option name to a string, a number, a Boolean, or an array of strings. The plugin's object can also carry an optional `mcpServers` field, which holds per-server user configuration values in the same shape.

```json
{
  "pluginConfigs": {
    "deployer@acme-tools": {
      "options": {
        "api_endpoint": "https://api.example.com"
      }
    }
  }
}
```